**Can each developer use the `ant` CLI against our self-hosted Managed Agents server as themselves, or do we all share one key?**

Each developer can work under their own identity. A self-hosted Claude Managed Agents server accepts one shared server API key by default, but with single sign-on configured, developers can log in from a terminal through your organization's OpenID Connect (OIDC) identity provider.

The setup has four steps, split between two parties. The administrator registers an application in the identity provider and adds that application to the provider's issuer entry under `auth.issuers` in the server's settings file. Each developer then logs in with `cma-server-admin login` and points the `ant` CLI at the server by setting `ANTHROPIC_BASE_URL`.